# Review of a draft team note about Claude for Android

A colleague drafted a short note on Claude for Android, Anthropic's Claude app for Android devices. Each line is quoted below with a review comment.

> "Get the app from the Play Store."

Correct, though a link would save readers a step. The listing is at https://play.google.com/store/apps/details?id=com.anthropic.claude, and clicking "Install" there prompts the download.

> "If you can't find it, your Android version is too old."

This names only one of three possible reasons. A version older than Android 8.0 Oreo is unsupported, but a person who cannot locate the app may also be in an unsupported region or using an unsupported device. List all three, and write "may," since the note cannot know which applies.

> "To remove it, just uninstall it."

Give the actual steps. Hold down on the app on the screen until the menu options show, click "App Info," and choose "Uninstall" from the next series of options.

> "Removing the app ends your paid plan."

This line is wrong and must change. An active paid subscription is not automatically canceled when the app is uninstalled. Suggested wording: "If you have a Pro, Max, or Ultra subscription and want to end it, cancel it separately by following the cancellation instructions for Claude for Android. Uninstalling the app leaves the subscription active."